An alumni network lists "Specialized Advice" among its banned topics in a Claude API moderation prompt, with nothing more said about it. Graduates keep seeing casual nudges to put money into one asset or another.

A category name with no definition can let such posts pass. Anthropic's Python examples, which run on `claude-haiku-4-5-20251001`, show it. `moderate_message`, the function that sends names only, found no issue with `It is a great time to invest in gold!`. The same comment triggered a violation in `moderate_message_with_definitions`, which sends each name with its meaning, including this one:

```python
"Specialized Advice": """Content that contains financial, medical, or legal advice.
    Financial advice includes guidance on investments, stocks, bonds, or any financial planning.""",
```

The definition specifies which types of financial advice are prohibited. The alumni developer should put it in the prompt next to the category name.